Luis, a demand generation specialist, saved several lists of target companies last quarter and now wants to return to them from a Claude conversation. He is also curious which other tools relate to his team's wider sales and marketing work.

The ZoomInfo connector for Claude includes five tools for audiences, engagements and go-to-market context:

```
browse_audiences
get_audience
browse_engagements
get_gtm_context
update_gtm_context
```

An audience is a result set saved in ZoomInfo for activation, so `browse_audiences` and `get_audience` are the names relevant to Luis's saved lists. The tool named for engagements is `browse_engagements`. GTM stands for go-to-market, and the connector has two tools for that context, `get_gtm_context` and `update_gtm_context`. ZoomInfo's listing describes its product as a "GTM intelligence layer" for revenue teams.